**Which MCP tool calls which Managed Agents endpoint**

Each Claude Managed Agents endpoint that Anthropic's TypeScript MCP server quickstart (in claude-quickstarts) maps 1:1 is reached through a named tool. `GET /v1/agents[/{id}]` backs `list_agents` and `get_agent`. A new session comes from `POST /v1/sessions`, exposed as `create_session`, and `GET /v1/sessions/{id}` is `get_session`. Posting to `/v1/sessions/{id}/events` is how both `send_message` and `interrupt` work, while `GET /v1/sessions/{id}/events` is `list_events`. Finally, `POST /v1/sessions/{id}/archive` appears as `archive_session`, for eight endpoint-mapped tools in total.